Checking a reported business number is possible by opening the underlying rows in a sortable, searchable data table. Alongside those rows, each answer comes with an account of the source data that was queried and of the filters and calculations that were applied. Both means of verification are listed in the Claude marketplace as features of the data agent Coefficient SuperAgent.